The roll-forward skill in Anthropic's anthropics/financial-services repository requires its schedule to foot, meaning the lines must add up to the ending balance:

```
X + A + B − C − D + E + F = Y
```

Here X is the beginning balance, A additions, B accruals booked, C reversals of prior accruals, D payments or settlements, E reclasses or adjustments, F foreign exchange (FX) translation and Y the ending balance. When the equation does not hold, the skill treats the gap as an unexplained item and tells Claude to surface it rather than plug it.